Brian Impact Foundation was launched by Brian Beom-su Kim, the founder of Kakao. In 2021, Kim pledged to give more than half of his $8.9 billion net worth to social causes. He created the foundation to support individuals and organizations that use technology, especially AI, to solve social problems, according to Anthropic's case study on the organization.